**OpenID Connect Initiation Url and JWK method for the Claude LTI key**

The OpenID Connect Initiation Url and the JWK method are fields of the Claude LTI Developer Key, which a Canvas administrator fills in when linking Canvas to Claude for Education. Each has its own value:

```
OpenID Connect Initiation Url: https://claude.ai/api/lti/login
JWK method:                    https://claude.ai/api/lti/keys
```

The two addresses share the `https://claude.ai/api/lti/` prefix and differ in their final segment, `login` or `keys`.